**Q: My understanding is that once a workspace points at an `anthropic_external_key`, I'm basically stuck with its KMS settings. Is that right?**

That's right. In the Anthropic Terraform provider, `anthropic_external_key` is an organization-scoped CMEK external key config, and workspaces attach to it. As soon as any workspace references the config, its provider fields (the KMS provider identity and auth coordinates set in `provider_config`) become effectively immutable.

The reason is decryption. Data that the workspace has already encrypted needs that config in order to be decrypted. An archived workspace counts as a reference too, since its data remains encrypted under the config.